**Q: Our Claude organization has an IP allowlist and tenant restrictions set up on the Enterprise plan. So Slack messages to Claude are covered by those already, correct?**

They aren't. The IP allowlist and tenant restrictions, which are available on the Enterprise plan, don't cover the messages people send Claude in Slack through Claude Tag. Having both configured doesn't limit who can message Claude there.

To control who can invoke Claude in Slack, have an Owner set the Claude Tag restriction. On an Enterprise plan that's **Restrict to roles with Claude Tag access**, which limits Claude to members whose role grants the **Claude Tag in Slack** capability, in DMs as well as channels. Under **Claude's access**, open the **Channels** tab, select the **Slack** row, and use the **Advanced** tab.